Staging the rollout of a new agent version in Claude Managed Agents (beta) calls for sessions that run a chosen version. An ID string selects the latest version, so a developer who wants an exact one passes an object with `"type": "agent"` instead. In the Python SDK, with an existing `agent` and `environment`, this keeps the new session (the agent's instance in that environment) on version 1:

```python
pinned_session = client.beta.sessions.create(
    agent={"type": "agent", "id": agent.id, "version": 1},
    environment_id=environment.id,
)
```

The technique is called pinning the session to an agent version.